`aws-external-anthropic.{region}.api.aws` is the host that serves the Compliance API Activity Feed on Claude Platform on AWS, with `{region}` set to the region of one of your workspaces. This HTTPS request, signed with your AWS credentials, returns only Access Transparency events, the records of Anthropic personnel viewing your data:

```http
GET https://aws-external-anthropic.{region}.api.aws/v1/compliance/activities?activity_types%5B%5D=anthropic_access
anthropic-version: 2023-06-01
```

The `activity_types%5B%5D=anthropic_access` filter is optional. If you include it, leave the brackets encoded, or the signature won't match.